# Where things end up in Claude Managed Agents: a locator

Three different kinds of information come out of a Claude Managed Agents integration, and each has its own home. In this hosted product, an agent is a reusable configuration (tools, skills, model, system prompt), an environment is the sandbox configuration, and a session is one run.

| What you want | Where it is |
|---|---|
| IDs of agents and environments | `claude-lock.json` |
| Usage | `span.model_request_end` events |
| Files the agent produced | `/mnt/session/outputs/` |

**Resource IDs.** Agents and environments are written as files, `agents/<name>.md` and `environments/<name>.yaml`, so that they can live in version control. The `ant apply` command (`ant` 2.18.0 or later) syncs those files to the platform and writes the resulting IDs into `claude-lock.json`. An agent's ID is read from `resources["./agents/<name>.md"].id`. The lockfile stays beside the definition files, since without it the next `ant apply` creates duplicates.

**Usage.** A client that tracks consumption gets it from the session's event stream. The event type to watch is `span.model_request_end`.

**Artifacts.** Output files land in the `/mnt/session/outputs/` directory. To list them, the client passes the session's ID as `scope_id`:

```
files.list({scope_id: session.id, ...})
```

The first row belongs to setup and the other two belong to runtime. The IDs that the application needs are copied once into its own config or environment variables, so the running application does not depend on the lockfile, while usage and artifacts are gathered for each session.